Generic slides that skip the points you meant to make are a sign of thin input. Hand Claude your notes, the source file behind the presentation, or the earlier conversation on the topic, and repeat the request. This is the remedy in Claude Slides, the feature that builds decks in a conversation, whenever Claude was given too little to build on.